# The 30-second rule for Claude Code workflow scripts

A Claude Code workflow script can't run for 30 seconds at a stretch without awaiting something. A portion of the script that does so makes the workflow fail with this timeout:

```
Script execution timed out after 30000ms without yielding
```

The remedy is to have Claude correct the section of the script responsible for the unbroken 30-second run.